# Briefing: Token Revocation in Zoom OAuth

A Zoom integration acting for a user holds an access token for API calls and a refresh token for obtaining new access tokens. The token-lifecycle guide of the partner-built Zoom plugin, kept in anthropics/knowledge-work-plugins, lists four events that end their validity.

Two are user actions. When a user authorizes the app a second time, every previous token for that user becomes invalid and new tokens are issued. When a user removes the app, all of that user's tokens become invalid, and access returns only if the user re-authorizes.

One is a matter of time. A refresh token has a lifetime that varies; once it expires, the app can no longer refresh and the user must re-authorize.

The last is under the app's control: an explicit call to `https://zoom.us/oauth/revoke`. The request is a form-encoded POST whose `token` parameter carries the access token, authenticated with the client ID and secret in a Basic header:

```javascript
const revokeToken = async (access_token) => {
  await axios.post(
    'https://zoom.us/oauth/revoke',
    qs.stringify({
      token: access_token
    }),
    {
      headers: {
        'Authorization': `Basic ${Buffer.from(
          `${CLIENT_ID}:${CLIENT_SECRET}`
        ).toString('base64')}`,
        'Content-Type': 'application/x-www-form-urlencoded'
      }
    }
  );

  await deleteUserTokens(userId);
};
```

Although only the access token is sent, the refresh token is invalidated along with it, and both take effect immediately. From then on, any API request using the revoked token gets a 401. The example finishes by deleting that user's tokens from the database.